**Quick estimate needed: three flat sample inputs plus two nested ones on a tool. How many extra tokens?**

Roughly 700 input tokens. On the Claude API, every object in a tool's `input_examples` array (the optional list of sample inputs on a tool definition) adds input tokens, because the examples are included in the prompt next to the tool schema. An example holding a few flat values, such as `{"location": "San Francisco, CA", "unit": "fahrenheit"}`, comes to about 100 tokens. One that contains nested objects comes to about 200.

Your three flat examples therefore add about 300 tokens and your two nested ones about 400. Both per-example figures are approximations, so treat the total as an estimate and not an exact count.